**Q: Does `auth.claude.com` check that a token came from my specific server, or only from my identity provider? This is for Linked billing.**

It checks what you configure. For a Linked billing app (beta on the Claude API), Anthropic's authorization server accepts any token from your selected identity provider that fits the app's match settings. If another workload's tokens also fit, those are accepted too.

The **Client authentication** tab in the Claude Console offers two ways to define the match. A **Subject pattern** is compared with the token's `sub` claim. Alternatively, you can set claim conditions under **Advanced match options**. Whichever you use, make it as narrow as your back end allows.